**The Plugin Development Toolkit for Claude Code**

Anthropic's claude-plugins-official repository on GitHub contains a plugin called plugin-dev, whose full name is the Plugin Development Toolkit. It exists to help developers build other Claude Code plugins, and it gives guidance on four broad topics: hooks, MCP integration, plugin structure and marketplace publishing. MCP stands for Model Context Protocol.

The guidance is divided among seven specialized skills, each devoted to one part of plugin work. The skill named hook-development deals with the advanced hooks API and event-driven automation. Model Context Protocol servers are the subject of mcp-integration, and plugin-structure addresses how a plugin is organized and how its manifest is configured.

The remaining four skills concern settings and the components that a plugin can contain. Configuration patterns built on `.claude/plugin-name.local.md` files belong to plugin-settings. Slash commands, with their frontmatter and arguments, are taught by command-development. Autonomous agents, created with AI-assisted generation, are covered in agent-development. The last skill, skill-development, explains how to create skills with progressive disclosure and strong triggers.

Progressive disclosure is also the principle behind the toolkit's own design. In plugin-dev it means that a skill's core documentation is kept lean and is accompanied by detailed references, working examples and utility scripts. All seven skills follow this approach, so the pattern that skill-development teaches for new skills is the same pattern that shapes hook-development, mcp-integration, plugin-structure, plugin-settings, command-development and agent-development.